No approval notices have arrived for three weeks at a freight-invoice auditing service, and the on-call engineer takes the silence as proof that all is well. The service offers Enterprise Frontier Safeguards (EFS) to carriers and listens for `user_profile.program_status_updated` webhook events on Claude Platform.

Silence proves less than that, because status change events don't cover every change. They let the service check sooner, but the baseline is still a scheduled job that retrieves each carrier's user profile and reads `programs.efs` (`Programs.Efs` in C# and Go).

The schedule matters because approval isn't permanent. Anthropic can withdraw a customer's EFS approval and then refuse that customer's requests in a workspace with EFS on. A regular read of the profile surfaces the withdrawal earlier than a carrier's failed requests would.